User approval decides which memory files get changed when learnings from a Claude Code session are saved. After showing its proposed CLAUDE.md additions, Claude is instructed to ask whether the user wants them applied, and to limit its edits to the files that the user approves. This requirement is the fifth and final step of `/revise-claude-md`, a slash command in the claude-md-management plugin in Anthropic's claude-plugins-official GitHub repository.